Which businesses are growing right now? Dana, who sells office furniture to mid-sized companies, asks this every quarter. She reasons that a company adding staff or announcing new investment will soon need desks, and she wants a way to spot those companies before her competitors do.

The Apollo.io connector for Claude is built to surface this kind of evidence. Its listing in the Claude marketplace says it surfaces hiring, funding, and headcount-growth signals, and it names where those signals come from: company data and job postings. A signal here is an indicator about a company, such as open roles, funding, or a rising number of employees. Once Apollo is connected to Claude, Dana can ask about these three kinds of signals for the companies she has in mind. The connector's tools include `apollo_get_job_postings` alongside `apollo_search_organizations`.